Tunde fixed a bug in his team's deployment plugin for Claude Code and pushed three commits. A week later, teammates who had added his marketplace from its git repository still hit the bug.

The cause is in `plugin.json`. It sets `version`, and Tunde never changed it, so those users kept the old copy. For a plugin published through your own marketplace (a `.claude-plugin/marketplace.json` catalog in a git repository) with `version` set, a release means incrementing `version` and pushing.

Users then receive the new version in one of two ways. They can ask for it in their shell:

```bash
claude plugin update deploy-helper@your-marketplace
```

Or they can have auto-update on, a per-marketplace setting on the user's side that is off by default for your own marketplace. A listing in Anthropic's directory follows a separate update process.